An employment lawyer practicing alone takes most cases for a share of the recovery and wants her setup to reflect how she gets paid. The solo path of the `/cold-start-interview` skill, in the litigation-legal plugin of Anthropic's claude-for-legal repository, treats fee structure as the main driver and asks her to pick the type that fits most of her work. Contingency is the default assumption for plaintiff-side personal injury, employment and consumer work; for it the skill asks her standard percentage, pre-suit versus post-suit rates, the cost-advance posture (client, firm or hybrid) and the exposure at which she stops taking a case on contingency. Hourly/retainer covers the rate, standard retainer and trust-account mechanics. Flat fee covers matter types and fee range. Mixed asks her to describe the mix.